**Troubleshooting: a Claude API agent still runs out of context after prompt caching was enabled**

**Symptom.** A tool-using agent on Claude Platform fills its context window partway through long tasks. Prompt caching was turned on for the tool definitions, and the failures continue.

**Cause.** Prompt caching is a cost feature. It reduces what subsequent requests pay for cached tokens, but those tokens still count in the context window. The space is being consumed by something that caching does not shrink, so the next step is to see which tokens dominate.

**If the history is full of old tool output,** add context editing. A `tool_result` block holds the output of a tool call, and a long agent loop can generate hundreds of them. Many were useful when they arrived and are irrelevant later. Context editing removes such blocks once they have served their purpose, and the conversation continues without a restart.

**If the results come from repetitive chains of small calls,** consider programmatic tool calling. Claude writes one code block that makes the whole sequence of calls, and Anthropic's code execution sandbox runs it. Five roundtrips of `tool_use` and `tool_result` become a single script that calls all five functions from inside the sandbox. The intermediate results never reach the conversation history, so there is nothing from those steps to trim afterward.

**If context usage is already high before much work is done,** look at the tool definitions. Set `defer_loading: true` on the tools and add a tool search tool, so that Claude discovers definitions on demand and they are no longer all loaded at the start.